**What do I catch when the Claude API answers 429?**

Status 429 reaches each Claude API SDK under a different name:

| SDK | Handler for 429 |
| --- | --- |
| Java, PHP | `RateLimitException` |
| Ruby | `RateLimitError` |
| Go | `apierr.StatusCode == http.StatusTooManyRequests` |
| Rust | `CallError::Api(error) if error.kind() == ApiErrorKind::RateLimit` |

In the Go row, `apierr` is a `*anthropic.Error` filled by `errors.As()`. Reaching the monthly spend cap also produces a 429, and the Messages API marks it with an error code. That code has the class `EnforcedSpendLimitReachedException` (Java, PHP) or `EnforcedSpendLimitReachedError` (Ruby). Write its handler first, or the rate-limit class will catch it.